**Q: I was planning to just name a company and get a spreadsheet back. The model-update skill in anthropics/financial-services always produces an Excel model, doesn't it?**

Not always. The updated Excel model is conditional: the skill lists it as an output only if the user provides the existing model. Step 6, "Output", names three deliverables:

- an updated Excel model (if the user provides the existing model)
- an estimate change summary, in markdown or Word
- an updated price target derivation

The summary and the price target derivation carry no such condition. To get a revised workbook from the model-update skill, supply the model that you want updated.